**Q: An engineer who handled our MCP tunnel token has left the team. I want the old token dead but the tunnel alive. Do I archive and recreate?**

Don't archive. Open the tunnel's detail page in the Claude Console and click **Rotate token** in the **Connection** section. That invalidates the current tunnel token and issues a replacement. The cloudflared connections that your tunnel stack has already established are not severed, so you can redeploy with the new value and let the old connections drain. The rotation is recorded in your organization's Compliance API activity log.

**Archive** does a different job: it stops the tunnel from accepting connections at once, permanently. Both actions take the organization's admin role. MCP tunnels on Claude Platform are in research preview.